**What your Claude API key does in a self-hosted setup**

Your Claude API key has two uses when Claude Managed Agents self-hosted sandboxes (beta) run on the Claude API: creating sessions and reading queue stats. Both calls are made from your own machine, with either the `ant` CLI or an SDK installed there. The key should never be placed on the worker host, which is the machine that executes the agent's tool calls, because those tool calls could read it.